The `event:` line and the `data:` line are the two halves of every Server-Sent Event (SSE) that the Claude API sends when a client streams over raw HTTP instead of through an SDK. The first line names the event. The second holds a JSON object whose `type` field repeats that name:

```
event: message_stop
data: {"type":"message_stop"}
```

The other events follow the same layout. For example, `event: content_block_stop` is followed by `data: {"type":"content_block_stop","index":0}`, where `type` again equals the name on the line above.